Go developers who wanted to call Anthropic's Organization API endpoints through the SDK gained that ability on 2026-08-26. On that date the client library also picked up previously missing `anthropic-beta` values and a beta display mode for thinking called `updates`. All three arrived in `anthropic-sdk-go` 1.67.0. The Organization API endpoints were later declared generally available in the Go SDK's 1.77.0 release on 2026-09-30.